Samuel is an Owner on a Team plan. He needs to change one variable in the Claude Code cloud environment that his whole company uses, so he clicks its settings icon in the environment selector. He sees the configuration but can't alter anything.

That icon shows a summary of a shared environment's configuration, and the summary is read-only for every member, Owners included. Editing happens elsewhere: an Owner creates, edits and archives shared environments on the **Cloud environments** page in admin settings, at claude.ai/admin-settings.

Each shared environment has a name, a network access level, environment variables in `.env` format, and a setup script. Samuel opens the environment from the admin page and updates the variable there:

```text
LOG_LEVEL=debug
```

Shared environments are available on Team and Enterprise plans.